The web fetch tool on Claude Platform is eligible for zero data retention (ZDR), with restrictions applying to Covered Models, but the websites it retrieves from have their own policies. Website publishers might retain request data according to those policies. Fetched URLs and request metadata are examples of such data. The tool's ZDR eligibility and this possible retention by publishers both hold for `/v1/messages` requests that use `web_fetch`.